Timing figures for a Managed Agents thread come back when you fetch it with `GET /v1/sessions/{session_id}/threads/{thread_id}`, the Claude API beta operation called Get Session Thread. The example response gives an active time in `active_seconds`, a duration in `duration_seconds` and a startup time in `startup_seconds`. These three values are grouped under the thread's top-level `stats` field.